`No changes` is the result that `terraform plan` should report when you run it a second time, after `terraform apply`, with the Anthropic Terraform provider (beta):

```bash
terraform apply
terraform plan
```

A plan that instead proposes changes you didn't make should be reported as a bug. File the report in the issues of the `anthropics/terraform-provider-anthropic` repository on GitHub, at https://github.com/anthropics/terraform-provider-anthropic/issues.